A Node.js job that needs a stored Claude Files API file as `output.txt` on its own disk has to request the file, convert the response body into a `Buffer`, and write that buffer out. In the TypeScript SDK (0.119.0 or later, with no beta header), those steps map to `client.files.download`, then `Buffer.from` applied to the awaited `response.arrayBuffer()`, then `fs.promises.writeFile`. This works only where the Files API exists, which excludes Amazon Bedrock and Google Vertex AI.

```typescript
import Anthropic from "@anthropic-ai/sdk";
import fs from "fs";

const client = new Anthropic();

async function saveLocally(fileId: string) {
  const response = await client.files.download(fileId);
  const content = Buffer.from(await response.arrayBuffer());
  await fs.promises.writeFile("output.txt", content);
}
```